**Asking Claude to talk less or more in a channel**

Typing "@Claude only respond in this channel when someone @-mentions you" in a Slack channel switches off Claude Tag's unprompted replies there, and "@Claude respond to messages here even when nobody mentions you" switches them on. A confirmation from Claude follows. A refusal comes instead if **Channel member edits** has been set to **Block** by an Owner or a Claude Tag admin. What these requests modify is the channel's **How Claude participates** setting.